**All server-side tools run on Anthropic's side, so I assumed any URL they output is trusted by web fetch. My code execution step printed one and the fetch failed.**

That assumption is too broad. The web fetch tool on the Claude API accepts URLs from just two server-side tools: web search and web fetch itself. Output from other server-side tools, such as code execution, the MCP connector, or tool search, is not an allowed source. A URL seen only in your code execution output therefore counts as never having appeared, and the fetch returns `url_not_in_prior_context`.

To make that address fetchable, put it in one of the allowed places. A user message works, and so does the result of a client-side tool, which is one your application runs itself.